**Focus view in Claude Code for VS Code**

Focus view is a chat-menu toggle in the Claude Code VS Code extension, added in version 2.1.221 on August 4, 2026. It hides tool activity behind an expandable summary for each turn, with a live indicator of the running tool. Switch it with `Ctrl+Alt+F` or with the "Claude Code: Toggle Focus view" command.